Creating a session with an opening message sets the agent working at once on a self-hosted Claude Managed Agents server. If a follow-up message is sent while that first turn is still running, a reader that stops when a turn ends may exit on the first turn's finish and miss the answer to the follow-up. The way to avoid this is to check the session in the console or with `ant beta:sessions connect`, and to send only once it is idle.